# Worked example: an interrupt in a Managed Agents session

A developer has built a chat front end on Claude Managed Agents (beta Claude API). It reads the session's event stream with `event_deltas[]=agent.message`, so replies are previewed as `content_delta` fragments. Because `agent.thinking` was not requested, its start-only preview is not sent: the stream previews only the types a client names, and the parameter can be repeated to name both.

**Case A: the interrupt lands in the middle of a reply.**

1. The user's request appears on the stream as a `BetaManagedAgentsUserMessageEvent`.
2. Fragments of the answer begin to arrive.
3. The user presses stop. A `BetaManagedAgentsUserInterruptEvent` pauses agent execution and hands control back to the user.
4. The model request has ended early, so no final `agent.message` follows. The terminal `span.model_request_end` closes the preview, and the front end stops its typing indicator there. An error would end the preview in the same way.

**Case B: the interrupt lands during a custom tool call.**

1. The agent calls a custom tool, which the client executes. Normally the client would finish by sending `user.custom_tool_result`, and a pending execution that needs approval would be approved or denied with `user.tool_confirmation`.
2. The user interrupts, and the server closes the call before the client has answered.
3. A result carrying that call's id appears on the thread that made the call, although the client never sent it.
4. The client treats the call as finished. It stops the tool if it is running, does not start it if it had not begun, and sends nothing further for that id.

An interrupt is one example of such a closure, so the client checks for results it did not send on every custom tool call.